When output from a litigation-legal skill feels off after a short setup, the plugin's own advice is that the cause is usually a default that needs tuning. The short setup collects only role, practice setting and integrations (together called Part 0) and the path branch. Risk calibration, house style and case-theory scaffolding are filled in with defaults, and every unasked item in the config is marked `[DEFAULT]`. This is how the quick start path of `/cold-start-interview` works in Anthropic's claude-for-legal repository.